**Reference card: constant, copied and derived values in the Security posture OCSF mapping**

A converter from Anthropic's Compliance API Security posture activities to Open Cybersecurity Schema Framework (OCSF) 1.6.0 fills attributes in three ways. This card gives examples of each, so that an implementer knows which kind of code an attribute needs.

**Constants: hard-code these**

- `metadata.product` is `{ "vendor_name": "Anthropic", "name": "Compliance API" }` on every event.
- `severity_id` is `1` (Informational) on every event. Alert priority is decided elsewhere, in the detection rule that raises the alert.

**Copies: move the value without altering it**

- `type` goes to `metadata.event_code`, so an attestation event shows `org_security_control_attestation_updated` there.
- `actor.service` goes to `actor.app_name`, and only when the actor is a `system_actor`. Teams on OCSF 1.9.0 should note that this release deprecates `actor.app_name` in favor of `actor.application`.

**Derived values: look up or calculate**

- `activity_id` for an attestation activity (class `3004`, Entity Management) comes from `action`.
- `type_uid` is calculated as `class_uid * 100 + activity_id`.
- `activity_name` is set to the `action` value when `activity_id` is `99`.

The derived group in Python:

```python
ACTIVITY_IDS = {"attested": 1, "changed": 3, "renewed": 3,
                "cleared": 4, "lapsed": 11}

def derive(action: str) -> dict:
    activity_id = ACTIVITY_IDS.get(action, 99)
    out = {"class_uid": 3004, "activity_id": activity_id,
           "type_uid": 3004 * 100 + activity_id}
    if activity_id == 99:
        out["activity_name"] = action
    return out
```

Calling `derive("attested")` returns `type_uid` `300401` (Create), `derive("cleared")` returns `300404` (Delete), and `derive("lapsed")` returns `300411` (Deactivate). A string that is not among the five keys falls through to `99` (Other) and `300499`, with the string itself as the activity name.